Kenji set up his Python client so that Claude replies that stop early are continued for him. It works for ordinary messages, so he assumed his overnight batch jobs were covered as well. They aren't: nothing continues those.

`BetaAutoResumeMiddleware`, the beta middleware in the Anthropic Python SDK that resumes unfinished turns, leaves three kinds of request alone:

- requests that set `thread` themselves
- `count_tokens()` calls
- batches

If one of those requests needs the `resumption-2026-10-08` beta, Kenji has to pass that string in `betas` on the request himself.

The `thread` exception concerns requests where his code sets that field directly. A message thread created with `client.beta.messages.thread(...)` does resume its turns, within the middleware's limits, provided the middleware was added directly to the client.